A profile that stands in for Claude Desktop's bootstrap server during an outage, with `bootstrapEnabled` at `false`, shouldn't carry anything tied to a single person, so a personal MCP server token and similar identifiers stay out. Where the server normally issues an inference credential per user, a temporary credential made for the profile replaces them. Plugins need the opposite treatment: omitting a marketplace causes the app to uninstall that marketplace's plugins. Prevent this by carrying over every entry in `allowedPluginMarketplaces`.